Webhook features came to the Anthropic CLI (`ant`) in two releases. Org webhook endpoints and events for user profile enforcement were added on 2026-10-20 in version 1.44.0. Events reporting the failure and the recovery of an external key followed on 2026-11-17 in version 2.11.0, whose other feature was beta support for a request parameter named `billing_policy`.